The `web_tools` settings of a self-hosted Claude Managed Agents server must be compatible with an agent's web tools. While they conflict, two operations return `400`: saving the agent and starting a session with it. A message ending in a phrase like `web_search is turned off` means web tools are off. Turn them on for the server, or add this to the agent's entry for that tool:

```json
"enabled": false
```